# How to Let Another Person Text the Assistant Through the Claude Code iMessage Plugin

After installation, the Claude Code iMessage plugin passes your own self-chat messages without any setup. Its default `allowlist` policy stops every other sender until you add them. These steps add one.

**1. Find the handle address.** A handle address is how iMessage identifies a sender, and its form matches what is shown at the top of the conversation in Messages.app. A phone number uses `+country` format, with the `+` kept and no spaces or dashes, as in `+15551234567`. An email handle is the Apple ID email, such as `someone@icloud.com`. When the exact form is unclear, look at the output of the `chat_messages` tool. Under the `pairing` policy, the pending entry in `access.json` shows it too.

**2. Add the handle.**

```
/imessage:access allow +15551234567
/imessage:access allow friend@icloud.com
```

**3. Check the result.** Run the command with no arguments to print the current policy, the allowlist, pending pairings and enabled groups.

```
/imessage:access
```

**4. Skip the restart, in most cases.** These commands edit `~/.claude/channels/imessage/access.json`, which holds all of the channel's access state, and the server re-reads that file whenever a message comes in. The exception is a server running with `IMESSAGE_ACCESS_MODE=static`, which stays on the configuration that was on disk when it booted.

**5. Revoke access later if needed.**

```
/imessage:access remove +15551234567
```

This takes the handle off the allowlist.